A new investor relations associate learns that an agent now reviews the quarterly statements. He wonders whether a clean result means the statements go out to limited partners automatically, leaving him nothing to send.

They do not go out automatically. The Statement Auditor managed agent, from Anthropic's repository anthropics/financial-services, audits pre-generated LP statements but only recommends pass or hold. Its README states the limit under the label "Not guaranteed": "this agent recommends pass/hold; IR distributes after human sign-off." The order of events is fixed by that line. The agent makes its recommendation, with the `flagger` tier producing `./out/signoff-<batch>.xlsx`; a person signs off; and then IR distributes the statements. A pass from the agent is a recommendation, and it does not replace the human sign-off.